`AnthropicBedrock()` fails at construction with a `ValueError` in `anthropic` Python SDK 1.x if no AWS region is configured, and its async counterpart `AsyncAnthropicBedrock()` does the same. These are the SDK's Bedrock clients. Under 0.x the missing region produced only a warning, after which the client used `us-east-1`.

```python
# No region configured anywhere
client = AnthropicBedrock()  # 0.x: warns, uses us-east-1; 1.x: ValueError
```